Late requests in a Claude API agent loop carry far more input than early ones, even when the newest message is short. Turn 30 includes the system prompt, the tool definitions and all the turns that preceded it, and turn 31 includes all of that again. By the end of a 40-turn task, the very first turn has gone out 40 times. The mechanism is full-conversation resending, which happens on every turn of an agentic task.